Before blocking an hour on his calendar, a freelance developer building a document-processing agent for a client wanted to check that a session would cover both the building blocks and ways to keep the bill down. The topics listed for "Build Agents with the Claude Platform on Google Cloud," the Anthropic and Google Cloud webinar scheduled for November 17, 2026, covered both. One topic was how to build an agent with code execution, the Files API, Agent Skills and the Advisor tool. Another was how to manage cost and performance with prompt caching and batch processing. A third was getting started with existing Google Cloud IAM credentials, with usage billed on the Google Cloud invoice and drawn down from the Google Cloud commitment.